# Decision Guide: When to Load k12-lesson-plan-creation

The description of `k12-lesson-plan-creation`, a lesson-building skill in Anthropic's anthropics/k12-teacher-skills repository, sets out when Claude should load it. The core signal is that a teacher needs new instructional content created. The questions below apply that test.

**Did the teacher ask for a plan by name?** Load the skill. Requests for a lesson plan, a mini-lesson, a unit plan or a daily plan are explicit triggers.

**Did the teacher only imply the need?** Load it here too. The description gives two examples of implicit intent: "I'm teaching long division to 5th graders" and "need to teach photosynthesis tomorrow."

**Are the grade, subject or topic missing?** Missing details are no reason to wait. The skill is meant to be loaded before Claude asks any clarifying question about grade, subject, topic, standard or timing.

**Is the request for grading, a rubric, assessment feedback, a quiz or a standards lookup?** Leave the skill unloaded. The description tells Claude to answer those five kinds of request directly.

**Is it a passage rewrite?** The skill does not cover passage rewrites.

**Does the teacher want an existing lesson differentiated?** That work belongs to a separate skill in the same repository, `k12-lesson-differentiation`.

**Is it a new lesson that calls for differentiated, tiered or leveled materials?** Use `k12-lesson-plan-creation` alone. Such a request counts as one planning request, the leveled materials are produced inside the lesson package, and `k12-lesson-differentiation` should not be invoked as well.